A startup founder sees the capability his product needs listed among the upcoming priorities for the Model Context Protocol (MCP). He is about to promise customers that it will ship in the next specification release.

He should hold that promise. Under SEP-3398, the MCP release cycle proposal accepted 2026-10-14, roadmap inclusion establishes review priority only. It guarantees neither acceptance nor a place in any particular release.

The roadmap comes out of the planning phase, which runs from 8 to 6 months before release. In that period the Core Maintainers propose a roadmap, gather feedback from maintainers and Working Groups, and publish priorities covering a six-to-twelve-month horizon. Planning also identifies dependencies across Working Groups and SDKs. With releases six months apart, that horizon can reach past the next release, and the proposal he needs still has to be accepted.